**Q: Can one permitted MCP tool be visible to Claude from the start while another permitted one is deferred for tool search?**

Yes. In the MCP connector (beta, Messages API), an `mcp_toolset` can combine an allowlist with per-tool loading settings. The `defer_loading` option, used with the tool search tool, keeps a tool's description from the model initially.

```json
{
  "type": "mcp_toolset",
  "mcp_server_name": "google-calendar-mcp",
  "default_config": {"enabled": false, "defer_loading": true},
  "configs": {
    "search_events": {"enabled": true, "defer_loading": false},
    "list_events": {"enabled": true}
  }
}
```

The baseline is disabled and deferred. `search_events` overrides both values, so it is on and not deferred. `list_events` overrides only `enabled`, which leaves it on with `defer_loading: true` inherited from `default_config`. All tools absent from `configs` remain disabled.